Two engineers at an online bookshop disagree. One has replaced the returns specialist agent with written instructions and tools inside the main agent. The other says the first draft of those instructions is too rough for a fair contest with the old specialist.

Anthropic's October 22, 2026 article on folding subagents calls this the "folded in vs kept" comparison and says the `/claude-api hillclimb` skill can be used for it. Hillclimb is a Claude API skill that iteratively improves an app against an existing eval. After one subagent has been folded into a skill plus tools, the team lets hillclimb iterate on the skill and the tool descriptions, then sees whether the folded version matches or beats the original subagent. The article also advises looking at which tasks flipped between passing and failing, not only at the final score.